After a bike-rental company switched its reservation functions to strict tools on the Claude API, some long conversations ended with no reservation and no retry in the logs. Its retry code ran only when the last content block had the type `tool_use`, the block that carries a tool call.

That condition is not enough with strict tools. When generation stops at the request's `max_tokens` limit, the response can leave out the cut-off call entirely, so there may be no partial block to find. Retry with a higher limit after any `max_tokens` stop. In Python, reusing the original `client`, `messages` and `tools`:

```python
if response.stop_reason == "max_tokens":
    response = client.messages.create(
        model="claude-opus-5-6",
        max_tokens=4096,
        messages=messages,
        tools=tools,
    )
```

The last-block check is meant for requests without strict tools. If a request enables Resumable Messages, which are in beta, follow that feature's handling of `max_tokens` instead.